**Q: I took `using-wingspan-tools` in the Wingspan plugin for Claude to be reference material that only matters once something breaks. Is that a fair reading?**

It isn't. The description of `using-wingspan-tools` says to load it before any Wingspan tool call, so it applies to routine use from the start. The component holds the shared rules that every Wingspan tool call follows, and they cover four topics: ids, paging, previewing a write, and what the tools cannot do. Failures are handled by another component of the plugin, `troubleshooting-connection`, which diagnoses Wingspan connection and permission problems.